Self-started workers and per-session containers are the two sandbox setups in self-hosted Claude Managed Agents where you move files directly. With a worker that you start, put files in the working directory before sending the message and read results from that directory afterward. With a container that you start for each session, stage the session's files in a directory, mount it as the working directory, and collect files after the container exits.